**Reaching a tool through Zapier with nothing running in the background**

Pulling leads when a morning brief runs, or looking up a record when a business owner asks, needs no schedule, no polling and no Zap, meaning no standing automation in the owner's Zapier dashboard. Claude can call the tool's actions through Zapier's MCP server at the moment a skill runs, so billable Zapier tasks are consumed only by real use. According to the build-connector skill in Anthropic's small-business plugin, this arrangement covers most scopes. The skill makes it the default and calls it "on-demand actions."